**We're adding a "Back" button to an internal model picker built on the Claude API's model list. Forward paging works fine. What's the cursor for going backward?**

Take `first_id` from the page you're showing and pass it as `before_id`. In the List Models response (`GET /v1/models`), `first_id` is the ID of the opening entry in the `data` list, and the `before_id` query parameter returns the page of results that sits immediately before that object.

```bash
curl "https://api.anthropic.com/v1/models?before_id=$FIRST_ID" \
    -H 'anthropic-version: 2026-10-21' \
    -H "Authorization: Bearer $ANTHROPIC_API_KEY"
```

`$FIRST_ID` is the current page's `first_id`. Since that field is a string or null, your button handler should cover the null case.